One nightly run of an e-bike firmware team's release agent does three authenticated things: it opens a ticket through an MCP server, pushes a changelog to GitHub, and calls a build service with `curl`. A reviewer asks where each secret gets attached, since none is readable in the container.

Claude Managed Agents adds credentials after a request leaves the sandbox, by a different route for each case:

- **The ticket.** MCP tool calls pass through an Anthropic-side proxy, which fetches the credential from the vault (the managed credential store) and adds it to the outbound request.
- **The push.** On attached GitHub repositories, `git pull`, `git push` and GitHub REST calls go through a git proxy that injects the `github_repository` resource's `authorization_token`.
- **The `curl` call.** A vaulted environment variable is an opaque placeholder in the sandbox. The real value replaces it at egress, only on requests to the credential's allowed hosts.